A lab technician checks every plate herself and has told her supervisor she will ease off "once the AI is good enough." Neither of them can say what good enough means.

The Claude Academy course AI Fluency for Scientists (beta) turns that vague promise into a rule tied to an item, meaning one task in her personal benchmark for testing new models. The rule has a fixed form: when this item passes this reliably, I will make this change and keep this check. Lesson 39 gives an example close to her case: "When this item passes three runs in a row, I will stop checking every plate and check one in five." Here the threshold is three consecutive passes, and the remaining check is one plate in five. Any check that protects patients or that a regulator requires must be kept.